# Code Review: `format_document` Prompt for a Document Server

This review covers a first draft of a prompt (prepared instructions that clients request) for a Python FastMCP server on the Model Context Protocol (MCP). The server specializes in document operations and has an `edit_document` tool.

```python
def format_document(doc_id) -> list[base.Message]:
    prompt = f"Make {doc_id} markdown."
    return [base.UserMessage(prompt)]
```

**Scope: approved.** Prompts should relate to what the server is for, and formatting suits a document server.

**Parameter: change requested.** Declare `doc_id` with a type and a `Field` description:

```python
doc_id: str = Field(description="Id of the document to format"),
```

**Prompt text: change requested.** One short line adds nothing to what a user could write. The Claude Academy version of this prompt states the goal, supplies the id, asks for structure, and names the tool that Claude should use:

```python
    prompt = f"""
Your goal is to reformat a document to be written with markdown syntax.

The id of the document you need to reformat is:

{doc_id}

Add in headers, bullet points, tables, etc as necessary. Feel free to add in structure.
Use the 'edit_document' tool to edit the document.
"""
```

Naming `edit_document` also makes the prompt specific to this server's domain, and such specialization is one benefit of server prompts.

**Testing: required before merge.** Server prompts are expected to be high quality and well tested. Authors can refine a prompt before any user sees it, which gives quality control. Multiple clients can reuse the same prompt, and users rely on it for consistent results every time.